Subagents and background sessions in Claude Code can leave worktrees behind, and you rarely need to delete these extra checkouts by hand. Claude Code can clear them out automatically, but only those that contain no work and have also passed a certain age. That age is set by `cleanupPeriodDays`; a leftover worktree has to be older than this value to qualify for removal.